**Q: As a longtime Fibery admin, I want the actual tool names. Which ones does Claude get for building out a workspace?**

The tool list on the Fibery plugin's Claude marketplace page includes these for creating workspace structure and content:

```
create_databases
create_entities
create_automation
create_custom_app
create_custom_app_dev_token
create_report
```

Going by their names, they cover databases, entities, automations, custom apps, a dev token for custom apps, and reports. They line up with what the listing says Claude can do in Fibery: set up databases and automations, build a custom app on your data, and turn answers into live reports. The same list also has separate tools for fields, tabs, comments and files.